**What does openshell-policy admit it can't stop?**

The openshell-policy design in anthropics/claude-quickstarts names three cases where nothing in it helps. An agent can send data out through a host it is allowed to reach, and no proof prevents that; the README's "Writing a ceiling" part is where it points for this. An agent that escapes the workload container is not held by anything in the design either, since that boundary belongs to NVIDIA OpenShell and Docker. Finally, nothing stops someone from putting back an old signed ceiling, the file stating the most access a kind of agent may have. The design lists that last gap among its open points.